**Our IAM permissions and KMS key policy look right. Can Anthropic still refuse to attach our key to a workspace on Claude Platform on AWS?**

Yes. Two organization-level conditions apply to customer-managed encryption keys (CMEK) on Claude Platform on AWS, apart from anything you configure in IAM or AWS KMS. The Compliance API must be on, and Anthropic must have approved your organization for Access Transparency. If either one is missing, Anthropic can refuse to attach the key. The Access Transparency approval comes from Anthropic, so editing the key policy can't supply it. Check both conditions before you try to attach the key to a workspace.